**The 60-second allowance of a Claude Enterprise MCP tunnel client**

The tunnel client of a Claude Enterprise MCP tunnel has a fixed stop sequence: it refuses new requests and allows calls already open as much as 60 seconds to end. A single Docker Compose host feels this as a gap during a change. No new request is taken until the open calls have ended and the replacement tunnel client has connected. Applying the change with the no-gap procedure avoids that pause.